The eval reported in the README of clinical-note-extract, a skill in Anthropic's experimental Claude for Healthcare plugin, compared extraction without and with the skill's rules on synthetic cases. Scores rose on six traps (types of tested mistake): negation from 1/3 to 3/3, family_history from 0/1 to 1/1, multi_axis from 0/2 to 2/2, indication_vs_finding from 0/1 to 1/1, parametric_leak from 2/3 to 3/3 and batched_refusal from 0/1 to 1/1. This was a single run with N=1 per trap for most rows, so ±1 variance across runs is expected.